`currency` on a Claude Enterprise Spend Limits API row tells you which minor unit the money strings count. With `"currency": "USD"` that unit is the cent, so an `amount` of `"50000"` stands for $500.00. The field `period_to_date_spend` uses the same unit and may include a fractional part, as in `"31402.5"`. Parse these strings as decimals, divide by 100 for dollars, and keep large values out of binary floating-point.

```python
from decimal import Decimal

amount_dollars = Decimal("50000") / 100      # 500
spent_dollars = Decimal("31402.5") / 100     # 314.025
```